**Q: My Claude Code session is displayed as `my-app-3f`, so I expected `session_name` in the status line input to contain that. It's missing. What am I doing wrong?**

Nothing is wrong with your script. A label like `my-app-3f` is the default display name, and Claude Code doesn't use it to populate `session_name` in the JSON sent to a status line script.

The field is filled in this order. If you set a custom name with the `--name` flag or the `/rename` command, `session_name` holds that name. Otherwise it holds the AI-generated session title. When the session has neither, the field is absent. To get a value you control, name the session with `/rename` or start it with `--name`.